**Kept changes that come back out**

A kept change, in a measured latency-optimization search for a Claude API workload, is one that did its job when measured against the baseline (the current setup). The status does not guarantee a place in the final configuration. Each kept change is later removed once from the chosen result on the eval, and if its removal changes nothing measurable on what it targets, it is taken out of the result. The reason is that fewer changes is better.